**`P3` (MCP SDK priority label)**

`P3` is the last of the four priority labels that Model Context Protocol (MCP) SDK repositories use. It marks nice-to-haves and rare edge cases. The labels ahead of it are `P0` for critical issues, `P1` for significant bugs affecting many users, and `P2` for moderate issues and valuable feature requests. An issue receives `P3`, or any other priority label, only if it is actionable.